Inspecting a SPIFFE JWT-SVID meant for Claude API federation starts with isolating the bare token from what `spire-agent api fetch jwt` prints, and the right filter depends on the SPIRE version. If the command only emits a labeled block, use:

```bash
awk '/^[[:space:]]*eyJ/{print $1; exit}'
```

If it can emit JSON, the result is an array of two elements, an SVID response followed by a bundle response, and this filter yields the token:

```bash
jq -r '.[0].svids[0].svid'
```

The JSON form is requested with `-output json`, a flag that some SPIRE versions do not have.